Step 3 of the prospect-intake skill in Anthropic's Claude for Financial Advisors plugin is titled "The Three Outputs". Claude writes each output as its own markdown file in the working folder:

- Output A, the prospect summary: `prospect-summary.md`
- Output B, the analyst handoff: `analyst-handoff.md`
- Output C, the what-to-expect memo: `what-to-expect.md`

The summary and memo are addressed to the prospective client, while the handoff is internal to the firm's analyst team.